**One file the runner can skip**

An eval runner for hill-climbing a Claude-powered app is finished with a round once per-case results, the aggregate and the transcripts are saved under that round's `vN/` directory. Adding code to maintain the trajectory's score file is unnecessary, because that file is rebuilt from the saved outputs by the report builder, and this is true of the lite builder as well as the full one. The file in question is `trajectory/scores.tsv`.